**How do I get a Claude client in Java, and what do I import?**

In the Anthropic Java SDK, call `AnthropicOkHttpClient.fromEnv()`. That class lives in `com.anthropic.client.okhttp`, while the types for a Messages API request and response (`Message`, `MessageCreateParams` and `Model`) sit in a different package, `com.anthropic.models.messages`:

```java
import com.anthropic.client.okhttp.AnthropicOkHttpClient;
import com.anthropic.models.messages.Message;
import com.anthropic.models.messages.MessageCreateParams;
import com.anthropic.models.messages.Model;

static void main() {
    var client = AnthropicOkHttpClient.fromEnv();
}
```

No key appears in the code. The SDK reads the `ANTHROPIC_API_KEY` environment variable automatically, and when that variable is not set it uses the credentials from signing in with `ant auth login`, a command of the `ant` CLI.